`runner.until_done()` is the last call in the streaming pattern for the beta tool runner in Claude's Python SDK, placed after the outer loop. The full sequence creates the runner with `stream=True`, loops over it to get one stream per turn, loops over each stream for events, and calls `get_final_message()` once the inner loop ends. The example uses `claude-opus-5-6` and a `calculate_sum` tool defined with `@beta_tool`.

```python
client = anthropic.Anthropic()
runner = client.beta.messages.tool_runner(
    model="claude-opus-5-6",
    max_tokens=1024,
    tools=[calculate_sum],
    messages=[{"role": "user", "content": "What is 15 + 27?"}],
    stream=True,
)

for message_stream in runner:
    for event in message_stream:
        print("event:", event)
    print("message:", message_stream.get_final_message())

print(runner.until_done())
```